**`icons` and `websiteUrl` on `Implementation` (SEP-973)**

The fields `icons` and `websiteUrl` are two optional additions to `Implementation`, the schema that describes a Model Context Protocol (MCP) implementation. SEP-973, a proposal created 2025-07-15 and now Final, introduced them so that clients can identify third-party implementations visually and link directly to their documentation.

```typescript
icons?: Icon[];
websiteUrl?: string;
```

SEP-973 records the design as accepted, and the current MCP specification governs present requirements.